**Decision guide: choosing an activity type for an identity question**

The Claude Compliance API endpoint `GET /v1/compliance/activities` accepts an `activity_types[]` filter, which cannot be combined with `exclude_activity_types[]`. The right value depends on the question being asked.

**Did someone start or remove directory sync?** Use `org_directory_sync_add_initiated` (object `OrgDirectorySyncAddInitiated`) to find when setup of the organization's directory sync was initiated. Use `org_directory_sync_deleted` (object `OrgDirectorySyncDeleted`) to find when the sync was deleted.

**Did an admin change organization discoverability?** Three types cover this. `org_discoverability_enabled` means an admin turned it on, `org_discoverability_disabled` means an admin turned it off, and `org_discoverability_settings_updated` means an admin updated its settings. A full history needs all three.

**Was a Microsoft Entra tenant attached or detached?** Filter on `org_entra_tenant_linked` (object `OrgEntraTenantLinked`) for a link and `org_entra_tenant_unlinked` (object `OrgEntraTenantUnlinked`) for an unlink. Both give the tenant's directory (tenant) ID in the `entra_tenant_id` string.

**When was an email domain verified?** Choose `org_domain_verified` (object `OrgDomainVerified`). The domain name, "example.com" for instance, is in `domain`, although that field may be missing or `null`.

**Did a verified domain's users start signing in through different identity provider connections?** Choose `org_domain_sso_routing_updated` (object `OrgDomainSSORoutingUpdated`), which lists the connections before and after. Check that the lists differ, because saving the single sign-on routing with no edits records this activity with identical lists.

A request for the Entra history looks like this:

```
GET /v1/compliance/activities?activity_types[]=org_entra_tenant_linked&activity_types[]=org_entra_tenant_unlinked
```